**Leaked connect token plus a revoked CA: can the engineer replace the CA right away?**

*Claude Enterprise MCP tunnel. The check found no unknown certificates or tokens, but our CA was revoked, calls are failing, and a connect token leaked earlier. Users are impatient.*

Handle the token first. When the check shows that your own certificate authority (CA) was revoked and nothing on the tunnel is unknown, calls fail until the CA is replaced, so waiting won't clear them. The order is fixed, though:

1. Because a connect token leaked, have new connect tokens deployed.
2. Then, the Owner asks the engineer to follow the "If the CA was revoked" steps.

Had no connect token leaked, the engineer would go straight to those steps.